Estimand, co-primary, alpha allocation, conditional power and Monte Carlo interval are meant to appear unexplained when Claude shortens a part of a clinical trial forecast report. The same goes for responder difference in percentage points, non-responder imputation, attenuation, winner's curse, tetrachoric correlation and mixture prior. The intended reader has a background in pharma development or biostatistics modelling, so these count as standard vocabulary. This terminology rule is part of the condense_part prompt in Anthropic's Clinical Trial Forecast skill.